**The inference profile ID format for Claude on `bedrock-runtime`**

Inference profile IDs identify Claude models in calls to Amazon Bedrock's `bedrock-runtime` endpoint. Each one joins three pieces in order: a routing prefix, a period, and the base model ID.

```text
{prefix}.{base model ID}
global.anthropic.claude-opus-5-6
```

The second line calls Claude Opus 5.6. Bedrock also takes the profile's full Amazon Resource Name (ARN) where the short ID would go:

```text
arn:aws:bedrock:{region}:{account-id}:inference-profile/{inference-profile-id}
```

The last segment of that ARN is the same prefixed ID.